**Q: I've covered all the `repository_*` errors for updating a Claude Tag Bundle's repos. That's every 400, right? And no conflicts to worry about?**

There are more. The Claude API's beta Update Bundle Repositories endpoint has four additional HTTP 400 codes:

- `bundle_attachment_not_supported`
- `bundle_on_call`
- `cmek_not_ruled_out`
- `cmek_operation_unsupported`

A conflict is possible too: `slack_channel_set_up_settings_conflict` arrives with HTTP 409. All five are reported as the value of `error.details.error_code` in the response body, the same place as the `repository_*` codes you already handle. The endpoint also has 403 codes and can return the general HTTP errors.